`"default"` is the string form of the `fallbacks` parameter on a Claude API beta `/v1/messages` request. It asks for the requested model's server-defined default fallback configuration, in place of an array of substitute models written by the caller. On a model that doesn't support fallbacks, the request runs on the requested model alone, so a declined request stays declined.

```json
{
  "fallbacks": "default"
}
```